Devon, a data engineer, would rather edit a config file than open a second interactive session just to accept a prompt. A teammate in his Claude Code agent team was resumed with the notice `Its agent definition was not restored`, because the folder its subagent definition came from had no saved trust.

The usual fix is to run `claude` in that folder and accept the trust dialog, but Claude Code also allows a direct edit. Devon opens `~/.claude.json`, finds the `projects["<path>"]` key that the debug log prints, and sets the `hasTrustDialogAccepted` entry under it to `true`. He should copy the key exactly as the debug log shows it instead of guessing the path. A parent folder's trust does not satisfy the check that blocked the definition.